**Q: Naming rules for Claude Code plugin agents?**

An agent's name goes in the required `name` field of its YAML frontmatter, and it is the identifier used for namespacing and invocation. The agent-development skill in Anthropic's plugin-dev toolkit sets three rules for it. The name must be 3-50 characters long. It may contain only lowercase letters, numbers and hyphens. Its first and last characters must be alphanumeric, so a hyphen can appear only inside the name. One of the skill's own examples satisfies all three:

```yaml
name: code-reviewer
```

Capital letters and underscores fall outside the allowed characters.